**Does the Zoom plugin for Claude have any sample code for a Contact Center web app that handles more than one engagement?**

Yes. The Zoom plugin is a partner-built Claude plugin in the anthropics/knowledge-work-plugins GitHub repository, and its contact-center skill includes a web example titled "Engagement-Aware State". Within the plugin directory (`partner-built/zoom-plugin`), the file is `skills/contact-center/web/examples/app-context-and-state.md`. The JavaScript in it shows a Zoom Contact Center web app that keeps a separate piece of state for each engagement, looked up by engagement ID, rather than one shared object for the whole app. The code covers SDK configuration, the initial data load, and listeners that react when the engagement context or the engagement status changes.